`runComprehensiveDiagnostic()` is an exported async function in the Zoom plugin's Comprehensive Network Diagnostic Pattern example for the Zoom Probe SDK. It creates an empty `statsHistory` array and pushes into it every `stats` object that the `startToDiagnose` callback receives. Once the final report is available, the function returns an object holding both `report` and `statsHistory`. Its closing lines read:

```javascript
const statsHistory = [];

const report = await prober.startToDiagnose(jsUrl, wasmUrl, config, (stats) => {
  statsHistory.push(stats);
});

return {
  report,
  statsHistory,
};
```